**Questions and Answers: The AWS SigV4 Fixtures in Anthropic Sandbox Runtime**

*What project do these fixtures belong to?*
They are part of anthropics/sandbox-runtime, the repository for Anthropic Sandbox Runtime (`srt`). The tool is a beta research preview that sandboxes processes with native OS primitives (`sandbox-exec` on macOS, `bubblewrap` on Linux) and proxy-based network filtering. The fixtures live in `test/fixtures/aws-sigv4-suite`.

*Is this the whole AWS test suite?*
No. The directory contains only a subset of the official AWS Signature Version 4 (SigV4) test suite, which is named `aws-sig-v4-test-suite`.

*Where did the files come from, and under what licence?*
They were vendored, or copied in, from boto/botocore, which ships its own copy of the suite under `tests/unit/auth/aws4_testsuite`. The Apache License 2.0 applies, and the fixtures' README points to NOTICE.

*Which code relies on them?*
The test file `test/sandbox/aws-sigv4.test.ts` uses them. Its subject is the SigV4 re-signer in the Sandbox Runtime proxy, and the fixtures serve to pin that re-signer's behaviour.

*Does each test vector bring its own credentials?*
No. A test vector is one signing case with its expected results, and all of the vectors sign with a single pair of fixed example credentials that comes from the suite itself.

*Do the region, service or date change between vectors?*
They do not. The region is always `us-east-1`, the service name is always `service`, and the date is always `20150830T123600Z`.